A data subject access request (DSAR) calls for an acknowledgment and a substantive response inside statutory timelines. In Claude for Legal, those drafts come from `/privacy-legal:dsar-response`, the DSAR Responder agent. A data processing agreement (DPA) can be compared with the team's playbook from either the controller's or the processor's side using `/privacy-legal:dpa-review`, the DPA Reviewer agent. Anthropic groups the two in the `privacy-legal` plugin, whose output is draft work for a lawyer to verify and is not legal advice.